**The merged TAGS section in tres-erp-rule-suggestions**

`tres-erp-rule-suggestions`, a skill in the TRES Finance plugin for Claude Code, instructs Claude to always show system-assigned classification activities and user-assigned custom activity labels together in one merged "TAGS" section. Listing classification activities on their own is ruled out. The skill's wording is: "Never present classification activities separately — they ARE tags."